Tax considerations and estate planning signals are two kinds of client-specific insight that a financial advisor may want to explore further. Claude can surface them, and other insights particular to a client, by analyzing that client's history, provided it has access to the relevant context. This claim comes from the Claude marketplace listing for Zocks, the product through which Claude gets that client context.